A QA lead at a ticketing company has a staging environment where every release is checked for broken features. She realizes that nothing probes it the way an outsider would probe the live site, so the first hostile scan a release meets happens in production.

Anthropic's article "Preparing your security program for AI-accelerated offense" recommends adding automated penetration testing to the continuous delivery pipeline. Its point is that a team can run the same scanning for staging that attackers will run against production systems. The advice belongs to the recommendation "Find bugs before you ship them," which says to assume that bugs reaching production will eventually be found and to test well before then. For the QA lead, this means making the penetration test an automated step in delivery, aimed at staging.